**Diagnostic guide: what to change in a team's Claude Cowork setup**

The remedies below come from Kate Hostetler, Senior Product Marketing Manager at Miro, speaking in a Q&A with Anthropic about Claude Cowork, the product that lets Claude carry out tasks autonomously with access to local files. They reflect her observations of Miro teams.

*If one reviewer is trying to check everything:* Hostetler said this stops being possible once the whole team builds. Move the standards out of that person's head, and out of the final review step, into the skills, so they accompany the work whoever runs it. At Miro she regards shared skills as critical team infrastructure.

*If a skill is about to go team-wide:* give it a quality pass first. Miro's version asks whether the skill cites sources, whether it respects data boundaries and whether it conflicts with another skill.

*If skills contradict one another, or are too long or detailed for anyone to know what they contain:* the team has overbuilt. Hostetler said it is tempting to pile on skills and automations, and the trap is leaving them unmaintained. She holds that such clutter lowers Claude's reliability instead of raising it.

*If colleagues only chat with Claude individually:* the team is at the opposite extreme and has never customized Claude. Lacking shared skills, projects, scheduled tasks and artifacts, it will "only ever see a fraction of the value," according to Hostetler.

*If the question is how to build well:* zoom out first. Hostetler's preferred approach keeps each piece clean and simple and then links the pieces, so that an automated trigger sets off the automation that in turn triggers the deliverables.